**Why MCP changed its resource-not-found error code**

The Model Context Protocol (MCP) reports failures as JSON-RPC errors, each carrying a numeric code. SEP-2164, "Standardize Resource Not Found Error Code," is a Standards Track proposal created on 2026-01-28 that reached Final status. It changed the code specified for a request whose URI matches no resource. The MCP specification had recommended `-32002` for that case, and SEP-2164 replaced it with `-32602`, the JSON-RPC code for Invalid Params.

Replacing a recommended code can look like a breaking change for clients, so the proposal examined how widely the old recommendation was actually followed. At the time, five of the ten MCP SDKs returned `-32002`: C#, Rust, Java, Go and PHP. TypeScript returned `-32602`, Kotlin returned `-32603`, Python returned `0`, and Ruby and Swift left the matter to whoever implemented the server. With half of the SDKs doing something else, no single code reliably told a client that a resource was missing.

The compatibility argument followed from that count. A client sturdy enough to work with servers built on the various SDKs had already taken one of two approaches: it recognized several error codes, or it handled every error in the same generic way. On that basis SEP-2164 concluded that moving from `-32002` to `-32602` would have minimal practical impact on clients, even though the specified value did change.

SEP-2164 is kept as a historical record of the design as accepted. Protocol changes made after it was finalized are not reflected in it, and the current MCP specification and its changelog hold the authoritative requirements.